**Using past deals and contract records after a review**

Knowing that "we already gave them 24-month cap on the last deal" can shape how a team negotiates the next one, so it helps to look up existing agreements with the same counterparty. After a vendor review, it is also useful to fetch the workflow template for that agreement type and to propose a new record with the memo attached and approvers already routed. Anthropic's claude-for-legal `vendor-agreement-review` skill assigns these steps to Claude when an MCP connector for the team's CLM (contract lifecycle management) system is connected.